Nadia runs developer operations for a logistics company whose engineers use Claude Code in auto mode, where a classifier reviews what Claude is about to do. An engineer asks to try the experimental option that lets Claude batch many commands into one script, and Nadia wants to know whether every command in the batch still gets its own review.

The option is Code Mode, in which Claude writes JavaScript that makes the tool calls and Claude Code runs it. In Code Mode, auto mode's classifier reviews the code, not each tool call. If one piece of JavaScript searches the repository, edits a file, and runs the tests, what the classifier examines is that JavaScript, not the three calls one by one. This is a listed limitation to accept before turning Code Mode on. The feature is off by default, so Nadia can weigh it before the engineer opts in.